**`client.beta().organization().external_keys()` in the Anthropic Rust SDK**

`client.beta().organization().external_keys()` is the Anthropic Rust SDK's beta accessor for an organization's external keys, served under `/v1/organizations/external_keys`. For managing keys it offers `create`, `retrieve`, `update`, `list` and `delete`. The first three return `BetaExternalKey` when awaited. `list` returns `Page<BetaExternalKey>`, and `delete` returns its own type, `ExternalKeyDeleteResponse`.

```text
create(ExternalKeyCreateParams)      POST   /v1/organizations/external_keys
retrieve(ExternalKeyRetrieveParams)  GET    /v1/organizations/external_keys/{external_key_id}
update(ExternalKeyUpdateParams)      POST   /v1/organizations/external_keys/{external_key_id}
list(ExternalKeyListParams)          GET    /v1/organizations/external_keys
delete(ExternalKeyDeleteParams)      DELETE /v1/organizations/external_keys/{external_key_id}
```